**Q: New to this. What is `zoom` for in Claude's computer use toolset, and do I have to support it?**

The `zoom` member of `computer_toolset_20260801` lets Claude read small text or dense UI that a downscaled screenshot makes illegible. Its input is `region: [x0, y0, x1, y1]`, the top-left corner followed by the bottom-right corner. You capture just that area at full resolution and return an image scaled to fit your usual screenshot dimensions, keeping the aspect ratio.

Supporting it is optional, but all members start out enabled, `zoom` included. If your environment can't make such images, withhold the member instead of answering its calls with errors:

```json
{
  "type": "computer_toolset_20260801",
  "configs": { "zoom": { "enabled": false } }
}
```